**Q: Forecast numbers in a strip profile: how are they supposed to be shown?**

As three scenarios. For financial projections, the fsi-strip-profile skill tells Claude to use Bear/Base/Bull cases and to lay them out in structured tables. The skill belongs to the investment-banking plugin in Anthropic's anthropics/financial-services GitHub repository, and it creates strip profiles, which are company profile slides for pitch books, deal materials and client presentations. The projection rule sits alongside the skill's broader formatting rule for financial data: use native PptxGenJS tables, added with `slide.addTable()`, or native charts, and never plain text prose or HTML tables.